**"Earlier setup template" on a Google Cloud bucket**

An earlier setup template message from **Test setup** in the Claude Console, or from the Admin API activate request, means your customer-owned storage bucket (Enterprise Frontier Safeguards, beta) needs the current Terraform file:

1. Add any new Anthropic accounts wherever you listed them.
2. Click **Finish setup**, enter your project's ID, and download the file over the old one.
3. Run `terraform init`, then your apply command with the same values.
4. Wait 10 minutes, then test or activate again.

Answer `no` and contact your Anthropic account team if the plan fails or would destroy or replace anything.